Aisha leads data engineering at a grocery chain. She wants to change the permissions carried by the Anthropic tokens that a forecasting job receives, and she would like to do it from a script.

The permissions are set by `oauth_scope` on the job's federation rule, the rule that mints access tokens for an external OIDC identity. The field holds the space-separated OAuth scopes granted on minted tokens. Using an `org:admin` OAuth token, the Claude API's Update Federation Rule endpoint can manage rules whose `oauth_scope` is `workspace:developer` or `workspace:inference`, and can set either value:

```bash
curl https://api.anthropic.com/v1/organizations/federation_rules/$FEDERATION_RULE_ID \
    -H 'Content-Type: application/json' \
    -H 'anthropic-version: 2026-10-21' \
    -H "Authorization: Bearer $OAUTH_TOKEN" \
    -d '{"oauth_scope": "workspace:inference"}'
```

Setting another scope, such as `org:admin`, or managing a rule that has one, may need a Console session.